Claude Code Action (anthropics/claude-code-action) supports multiple authentication methods. The first is the Anthropic direct API, which accepts either an API key or workload identity federation. The others are Amazon Bedrock, Google Vertex AI and Microsoft Foundry. The action itself is a general-purpose Claude Code action that answers questions and implements code changes on GitHub pull requests and issues.